Under the discernment-nudge skill from Anthropic's anthropics/skills GitHub repository, Claude must always answer the user's question completely first. The nudge, a short list of follow-up questions that helps the user scrutinize the reply, comes afterward. Claude appends it as plain text at the end of the answer, after a blank line, and the skill says it should be easy to skip.